`reps > 1` describes a hillclimb eval in which each case is run more than once, and it determines how report cells are formatted. A binary metric's cell shows the rep-level pass rate, meaning the share of repetitions that passed, as in `67% (2/3)`. A float metric's cell shows `mean ± sd`, the mean together with the standard deviation.